Marta maintains a Python service built on the Claude Agent SDK, and its dependencies were pinned months ago. She wants Claude to write a script that runs dozens of agents over her company's migration backlog, and she wonders whether her old install can do that.

The feature she wants is dynamic workflows, a Claude Code feature in which Claude writes a JavaScript orchestration script that spawns subagents. It requires Claude Code v2.1.154 or later. The Agent SDK bundles the Claude Code CLI that it drives, and `claude-agent-sdk` 0.2.90 and later bundle a compatible one, so raising the SDK version is enough:

```
pip install -U "claude-agent-sdk>=0.2.90"
```

Dynamic workflows are available on all paid plans, with Anthropic API access, and on Amazon Bedrock, Google Cloud's Agent Platform, and Microsoft Foundry.